**I'm new to this and I got the cookbook's research agent streaming to my terminal, but every event just says "message". How do I work out which one is the agent talking and which is the wrap-up?**

Look inside the JSON. The server in the Claude Cookbook "Hosting your agent" notebook (May 22, 2026) labels every Claude Agent SDK message `event: message`, and the `type` field in the `data:` JSON names the kind of message.

The agent's reply carries `"type": "AssistantMessage"`. The closing summary of the run, with duration, token usage and cost, carries `"type": "ResultMessage"` and arrives right before `event: done`. The notebook's stream also opened with an init event marked `"type": "SystemMessage"`. An `AssistantMessage` can hold a thinking block rather than reply text, as one did with `claude-sonnet-4-6` in that output, so check its content blocks too.